**Shared reference files of `inspection-to-capa`**

The `inspection-to-capa` skill in Anthropic's Claude for Manufacturing plugin loads five shared files at set points. `../../shared/contracts/ncr.md` covers the handoff and what blocks the member skill `root-cause-capa`. `../../shared/command-center.md` covers the Quality page and when "updated" may be said. `../../shared/live-dashboard.md` covers the Quality Register, with one row per nonconformance report (NCR), the banner and the fallback. `../../shared/computed-figures.md` is loaded before stating any figure, and `../../shared/approval-gates.md` is loaded at both gates.